**Decision guide: is it a delivery problem or a budget question in PaidSync?**

The PaidSync plugin for Claude works with a user's own ad accounts, and it sorts requests among skills, each intended for one kind of question. Three of them cover the cases below.

*If you have a question about your own paid ads and do not know where it belongs,* begin with the skill named `paidsync`. It is the start-here skill for any question about your paid ads or ad accounts, on platforms that include Google Ads, Meta (Facebook and Instagram), LinkedIn, TikTok, Microsoft Advertising, Snapchat, Reddit, Pinterest and X.

*If something is stuck, rejected or about to go live,* the matching skill is `campaign-check`. It applies on any platform, in these situations:

- a campaign is not spending, or it shows 0 impressions
- an ad was disapproved
- an account is suspended
- a payment failed
- you want a campaign checked before launch

*If the question is how much to spend and where,* `budget-pacing` is the one to use. Its subjects are whether you will overspend the monthly budget, pacing, where to add or move budget, which channel is worth it, whether to scale, a spend cap or alert, and a promo budget.

Both of the last two skills touch on spend, so look at what you are asking. "My campaign is spending nothing" belongs to `campaign-check`. "Will I overspend this month?" belongs to `budget-pacing`.

*If the answer leads to an edit in an account,* such as moving budget, the decision is yours. Under the PaidSync plugin, Claude is instructed to change an account only after you say yes.